An agent's frontmatter in Claude Code can carry `tools:` and `disallowedTools:` fields, and interactive mode already respected them. Release 2.1.119 brought the same behavior to `--print` mode. That release made a second fix to how agent definitions are applied: for built-in agents, the definition's `permissionMode` is respected when the agent is selected with `--agent <name>`.